**Claude Tag data deletion**

Claude Tag conversations are automatically deleted from Claude within 30 days if you disconnect the integration or uninstall the app. That 30-day window applies to what Claude holds. Your conversations in Slack itself follow your organization's Slack retention policies. Claude Tag is the integration that lets people work with @Claude inside Slack, and it is offered in beta on Team and Enterprise plans.